# Worked example: setting up a workspace with the Anthropic Rust SDK

An administrator wants a new workspace for a project team, with one member and an adjusted rate limit. The Anthropic Rust SDK handles all of it from `client.organization().workspaces()` and two accessors nested under it, `members()` and `rate_limits()`. In the code, each variable holds the params type named in its comment.

```rust
// WorkspaceCreateParams -> Workspace
client.organization().workspaces().create(workspace_params).await;
// MemberAddParams -> WorkspaceMember
client.organization().workspaces().members().add(member_params).await;
// RateLimitListParams -> Page<WorkspaceRateLimit>
client.organization().workspaces().rate_limits().list(list_params).await;
// RateLimitUpdateParams -> WorkspaceRateLimit
client.organization().workspaces().rate_limits().update(limit_params).await;
```

The first call sends `POST /v1/organizations/workspaces`. The second sends `POST /v1/organizations/workspaces/{workspace_id}/members`; a later `list(MemberListParams)` on `members()` sends `GET` to that path and returns `Page<WorkspaceMember>`, which shows who belongs to the workspace.

Next come the limits. Listing sends `GET /v1/organizations/workspaces/{workspace_id}/rate_limits`, and updating sends `POST /v1/organizations/workspaces/{workspace_id}/rate_limits/{rate_limit_id}`. Those two are the only methods on `rate_limits()`.

Over the life of the project, the administrator uses the other four workspace methods. `list(WorkspaceListParams)` sends `GET /v1/organizations/workspaces` and returns `Page<Workspace>`. `retrieve(WorkspaceRetrieveParams)` sends `GET /v1/organizations/workspaces/{workspace_id}`, and `update(WorkspaceUpdateParams)` sends `POST` to the same ID path. When the project ends, `archive(WorkspaceArchiveParams)` sends `POST /v1/organizations/workspaces/{workspace_id}/archive`. Retrieving, updating and archiving each return a `Workspace`, just as creating does.